After `POST /v1/dreams/{dream_id}/cancel` succeeds with a 200 on the Claude API, the body describes the whole dream (a job that reorganizes a memory store). It carries the timestamps `created_at`, `ended_at` and `archived_at`, plus `id`, `session_id`, `status`, `instructions`, `inputs`, `outputs`, `output_behavior` and `usage`. Nested inside `model` are `id` and `speed`, and inside `error` are `message` and `type`. With its `type` equal to `"dream"`, this is a `BetaDream` object from the research-preview Dreams API, whose shapes are volatile.